**Q: I'd like a Sonnet model that can write about 100K tokens in one response. Do the 4.x versions qualify, or only 5 and up?**

One 4.x version qualifies. Claude Sonnet 4.6 has a 128K-token max output and a 1M-token context window, the same limits as Claude Sonnet 5, Sonnet 5.5 and Sonnet 5.6. Claude Sonnet 4.5 and Claude Sonnet 4 fall short, with 64K max output and 200K context, at $3 input and $15 output per million tokens. Those two are also retired apart from specific cloud platforms: Claude Sonnet 4.5 survives on Amazon Bedrock (bedrock-runtime) and Claude Sonnet 4 on Claude Models on Google Cloud (Google managed). Where possible, default to the latest version, Claude Sonnet 5.6.